**Decision guide: the conditional parts of the 3-statement-model skill**

Several instructions in the 3-statement-model skill (model-builder plugin, Anthropic's anthropics/financial-services repository) apply only under stated conditions. These questions determine what Claude is told to add when completing a template.

**Did the user ask for margin analysis, or does the template explicitly require it?**
If neither, skip it. If so, show four margins on the Income Statement tab, each directly beneath its profit line and each computed over Revenue: Gross Margin (pricing power and production efficiency), EBITDA Margin (core operating profitability), EBIT Margin (operating profitability after depreciation and amortization) and Net Income Margin (bottom-line profitability). Their purpose is tracking operational efficiency and enabling peer comparison.

**Did the user ask for credit analysis, or does the template explicitly require it?**
The same test applies, and with no prompt the analysis is left out. When it is included, it goes on the Balance Sheet tab and comes with a hierarchy check validating that the Upside scenario has the strongest credit profile. Leverage should run Upside < Base < Downside, since lower is better. Coverage and liquidity should each run Upside > Base > Downside, since higher is better.

**Within credit analysis, are debt covenants known?**
If they are, add explicit compliance checks that compare actual metrics with the covenant thresholds.

**Does the template specifically require data from SEC filings (10-K, 10-Q)?**
If it does, consult `references/sec-filings.md` for detailed extraction guidance. That file is needed only when populating a template with public company data from regulatory filings.